**"Your organization has reached its extra usage spend limit." Same thing as the Claude Tag spend limit?**

No, it's a separate cap. Claude Tag posts this message in Slack when your organization's extra usage limit, rather than a Claude Tag spend limit, is what stopped the turn. It can show up in a DM or in a channel. The full text is:

> Your organization has reached its extra usage spend limit, so I couldn't finish this turn. A Claude.ai organization owner can raise it in Claude.ai admin settings (Usage), or it resets when the next usage period starts. Once either happens, mention me to retry.

A Claude Tag spend limit announces itself with "You've reached a Claude Tag spend limit" instead.